**Getting the stored files of a Plugin version**

To obtain the actual contents of a Plugin version, the Claude API hands back that version's `.zip` archive unchanged from how it was stored. Note that the Compliance API activity feed can record downloads of Plugins held in members' personal plugin marketplaces. The request is `GET /v1/organizations/plugins/{plugin_id}/versions/{version}/content`, and the endpoint is called Download Plugin Version Archive.